Aisha, a newly hired policy writer, signs in to Claude Desktop without trouble but has no model to choose. The help desk is about to reinstall the app and redo her device's settings.

That work would not help, because the device's configuration is fine. When a signed-in Claude for Government user has an empty model picker, either the user has no seat tier or none of the tier's models is available in Claude for Government. A seat tier determines which models a user is offered. The same cause applies when a **Configuration can't be used** or **Your organization's settings can't be used** banner appears and its **Details** or **Copy report for IT** text says the provider returned no usable models.

An organization owner should check Aisha's seat tier on the Users page of the Claude for Government portal, then the tier's models on the Seat tiers page.